Once a task has completed, the Model Context Protocol (MCP) party that requested it can collect the deferred output. SEP-1686, the Tasks proposal created on 2025-10-20, shows that output as a `content` array with a text item, alongside `"isError": false`:

```json
{
  "jsonrpc": "2.0",
  "id": 4,
  "result": {
    "content": [
      {
        "type": "text",
        "text": "Current weather in New York:\nTemperature: 72°F\nConditions: Partly cloudy"
      }
    ],
    "isError": false,
    "_meta": {
      "modelcontextprotocol.io/related-task": {
        "taskId": "786512e2-9e0d-44bd-8f29-789f320fe840"
      }
    }
  }
}
```

The request that fetches it carries `taskId` in `params` and uses the method `tasks/result`. This is the historical design of the experimental feature in the `2025-11-25` specification.